An engineer at an online furniture store is moving a stock-lookup MCP tunnel in Claude Enterprise to a different way of getting its certificates. She has started a second install next to the old one and assumes it will sit idle as a standby until she removes the original. Then she notices stock queries arriving at the new install.

That behavior is expected when changing the certificate option of an MCP tunnel. The change is made by running a second install with the new option and then removing the first. While both are connected, either install can receive any request. Both installs also count toward the tunnel limits during the overlap. She should plan capacity with both in mind: all installs together should total at most three tunnel clients, meaning pods and hosts, or one can be refused.